# Decision Guide: Choosing `tpc` and `role_type` for a Zoom Video SDK User

Zoom Video SDK authenticates each joining user with a JWT (JSON Web Token). Two of its claims settle where the user goes and what role the user has. The guidance here comes from the Video SDK authorization reference in the partner-built Zoom plugin for Claude.

**Which session should the user enter?** Set `tpc`, the topic or session name. It can be any string you choose, such as `"game-lobby-5"`. Give the same value to everyone who should meet, because all users joining with the same `tpc` join the same session.

**Should the user be able to end the session for everyone?** If so, issue `role_type` 1. Only a host or co-host can call `client.leave(true)` to end the session for all.

**Should the user be limited to removing themselves?** Issue `role_type` 0. When a participant calls `leave(true)`, only that participant leaves.

**Will the user be host or co-host?** For users holding the value 1, the order of joining decides:

| `role_type` | First to join | Subsequent joiners |
|---|---|---|
| 1 | Host | Co-host |
| 0 | Participant | Participant |

A user with the value 0 is a participant in either position, so joining first does not change that role.

**Is a runtime call needed to assign the role?** No. Host and co-host status is determined entirely by `role_type` in the JWT and not by runtime API calls. The reference says there is no need for `makeHost()` or `makeManager()` and directs developers to the JWT role instead.